**Command injection through `cmd.exe` and the SDK's response**

A value passed as a CLI argument can turn into an executed command when Windows launches a batch file. The launch becomes `cmd.exe /c`, the entire command line gets re-parsed, and there is no dependable way to escape input for `cmd.exe`. To close that risk, the Python Claude Agent SDK (since `claude-agent-sdk` 0.2.124) rejects a `.bat` or `.cmd` path for the Claude Code CLI on purpose. Seeing `Refusing to execute batch script` means the safeguard triggered, not that the installation is damaged.